**Overriding one workspace value and keeping another**

Say a Slack workspace stores these values:

```json
{"settings": {"enabled": false, "model": "opus"}}
```

One of its channels stores only this:

```json
{"settings": {"enabled": true}}
```

Claude is on in that channel, and the channel's default model is still `opus`, taken from the workspace. There is no need to repeat the model on the channel, because the Claude Tag API, in beta for Claude Enterprise organizations only, inherits every setting independently.